**Mock interview: explaining tool calls with the Anthropic Java SDK**

*Interviewer:* You have a Java class that represents a tool. Which SDK methods get it to Claude and back?

*Candidate:* Three, on the beta Messages types. `MessageCreateParams.Builder.addTool(Class<T>)` puts the tool in the request. When Claude asks for it, `BetaToolUseBlock.input(Class<T>)` turns the JSON parameters into an instance of my class. After I run it, `BetaToolResultBlockParam.Builder.contentAsJson(Object)` carries the outcome back to Claude.

*Interviewer:* So you send the result, read one more response and finish?

*Candidate:* Not safely. Claude can request further tools once it has seen results, so with a request for `Model.CLAUDE_OPUS_5_6` I test the stop reason of every `BetaMessage` and keep going while it is tool use:

```java
while (response.stopReason().map(BetaStopReason.TOOL_USE::equals).orElse(false)) {
    // build toolResults from response.content()
    createParamsBuilder
        .addMessage(response)
        .addUserMessageOfContentBlockParams(toolResults);
    response = client.beta().messages().create(createParamsBuilder.build());
}
```

*Interviewer:* Why two additions per pass?

*Candidate:* The first is Claude's own turn. It goes back unchanged, including any thinking blocks, so I don't filter it down to the tool calls. The second is a single user message that holds one `tool_result` for each `tool_use` block in that turn. Claude's message comes first and my results follow it.

*Interviewer:* If the response has three tool calls, is that three user messages?

*Candidate:* It is one user message with three results inside.

*Interviewer:* Must every application write this loop?

*Candidate:* No. The SDK has a tool runner that executes the tools and sends the results for you. The hand-written loop is for cases that need custom control over execution. Without that need, I would choose the runner.